# Anatomy of a short skill file: eli5

Among the files in the GitHub repository anthropics/claude-plugins-community is `eli5/skills/eli5/SKILL.md`, which defines the eli5 skill of the eli5 plugin. The file is brief enough to read whole:

```
---
name: eli5
description: Explain a topic like I'm a 5 year old. Use when the user types /eli5 <topic> or asks for a dead-simple picture explainer of how something works.
---

# eli5

Explain like I'm someone who knows nothing about this topic, using a HTML artifact with big pictures and few words.

Topic: $ARGUMENTS
```

The block between the two lines of dashes holds the skill's name and its description. That description does two jobs. Its first sentence states the purpose, which is to explain a topic at the level of a 5-year-old. Its second sentence names two occasions for using the skill: when the user types `/eli5 <topic>`, and when the user asks for a dead-simple picture explainer of how something works.

Below the heading comes the instruction to Claude, which settles both the audience and the format. The audience is a person who knows nothing about the topic. The format is an HTML artifact built from big pictures, with few words.

The closing line, `Topic: $ARGUMENTS`, is how the file takes in the subject to be explained. A user invokes the skill with its slash command, `/eli5`, followed by the topic. In the example from the plugin's README, `/eli5 how does DNS work`, the topic is "how does DNS work".